**Q: We're picking a model tier for a support chatbot on Microsoft Foundry (hosted on Azure), and we want to decide ourselves when long chats get summarized. What are our choices per family?**

The feature you want is on-demand compaction: your application sends the `compaction` parameter, and Claude returns a summary block that replaces the earlier messages. On Microsoft Foundry (hosted on Azure) it is in beta through the Messages API on seven models:

- **Opus (three):** Claude Opus 5.5, Claude Opus 5, Claude Opus 4.8
- **Sonnet (three):** Claude Sonnet 5.6, Claude Sonnet 5.5, Claude Sonnet 5
- **Haiku (one):** Claude Haiku 5.5

Whichever you pick, send the `compact-2026-09-04` beta header. The list applies to Azure hosting specifically, since Microsoft Foundry (hosted on Anthropic) has its own, longer one.